Results of discontinued operations need a separate line item, equity method investments need an entry for the share of the investee's income or loss, and transactions need to be properly classified by operating segment. Those tasks correspond to discontinued operations, equity method adjustments and segment reclassifications, the fourth through sixth reclassifications listed in Anthropic's `financial-statements` skill, which sits in the finance plugin of the knowledge-work-plugins GitHub repository.